**Using server-side tools with the Python tool runner**

Combining server-side tools with the tool runner in Anthropic's Python SDK became supported on 2026-01-13, in release 0.76.0. Help with running tools at all is older than that. The library first shipped its tool running helpers on 2025-09-17 as the one feature of release 0.68.0. A project that needs the runner to handle server-side tools should look to 0.76.0 rather than 0.68.0.